A technical writer named Tomás was preparing internal notes on the Model Context Protocol (MCP) and had bookmarked an accepted proposal, SEP-994 ("Shared Communication Practices/Guidelines," created 2025-07-17). He planned to treat its page as a living reference and quote it as the current state of affairs.

That would be a misreading of what the page is. SEP-994 has reached Final status, and a Final SEP like this one is preserved as a historical record of the design as it was accepted. Any change made to the protocol after finalization does not show up in it. When Tomás needs authoritative requirements, he should consult the current MCP specification together with its changelog, and cite SEP-994 only as a record of what was agreed.